Extended thinking is a Claude feature that gives the model enhanced reasoning for complex tasks. When it is turned on, Claude first creates `thinking` content blocks, where it outputs its internal reasoning, and then draws on insights from that reasoning to craft the final response. Because the reasoning has its own blocks, the feature also provides transparency into Claude's step-by-step thought process. On Claude Sonnet 5.5 the text of those blocks is empty by default, and a request has to set `"display": "summarized"` in the `thinking` parameter to receive a summary of the reasoning.